An agent framework maintained by Ngozi collects answers to a server's follow-up questions in a plain list. When a server asks two things at once, nothing ties each answer to its question.

The Model Context Protocol (MCP) proposal SEP-2322, "Multi Round-Trip Requests" (created 2026-02-03, Final), matches them by key. It defines parameters that any client-initiated request may include:

```typescript
export interface InputResponseRequestParams extends RequestParams {
  inputResponses?: InputResponses;
  requestState?: string;
}
```

The server's questions arrive in a map called `inputRequests`, under keys the server assigns. Every one of those keys must appear in `inputResponses` with its associated response. If the server asked under `github_login` and `capital_of_france`, Ngozi's retry answers under both of those keys, and `requestState` carries back the state string the server supplied. The SEP is a historical record, so the current MCP specification governs.